**Which npm packages a v2 MCP server needs**

Serving over Streamable HTTP is the only reason a TypeScript server on v2 of the MCP (Model Context Protocol) SDK needs this extra step:

```bash
npm install @modelcontextprotocol/express @modelcontextprotocol/node express
```

For development, the SDK v2 guide in Anthropic's mcp-builder skill adds the client package, the compiler, `tsx` and type definitions:

```bash
npm install -D @modelcontextprotocol/client typescript tsx @types/node @types/express
```

Whichever transport the server uses, its base consists of the `zod` schema library and the SDK's server package, installed with:

```bash
npm install @modelcontextprotocol/server zod
```